Planting calendars, delivery zones and a returns policy all sit in the system prompt of a garden center's help chat, which is written in Python on the Claude API. The developer put them there to keep instructions apart from what shoppers type.

Anthropic's guidance for Claude customer support prompts recommends a different split. Claude works best when the bulk of the prompt content is written inside the first `User` turn, which is the opening message on the user's side of the conversation. Role prompting, meaning the text that tells Claude who it is, is the only exception.

The system prompt therefore shrinks to a short role:

```python
IDENTITY = """You are Fern, a friendly and knowledgeable AI assistant
for Greenway Garden Center."""
```

The calendars, delivery zones, returns policy and other company and product information move into the first `User` turn.